The **Select a server** dropdown menu sits on the MCP server card in the Claude Console's Create session dialog box for Claude Managed Agents, and it shows MCP tunnels at the top of its list. It filters them in two ways: a tunnel must belong to the workspace chosen in the workspace picker, and it must have an active CA certificate. A tunnel that fails either test is left out. MCP tunnels on Claude Platform are in research preview.